A logistics company writes its dispatch assistant in Go and wants Claude to keep notes on delivery routes between shifts. The developer copied an example that holds those notes only in the program's working memory, and now wonders what must change before launch.

The feature is Claude's memory tool, whose file operations run in the application. The Go SDK has no memory helper, and neither does the Ruby SDK, so examples in both languages run the tool-use loop themselves: they receive a `tool_use` block, run the operation and return a `tool_result` block. PHP instead wraps a handler closure in its generic `BetaRunnableTool`.

All three examples rely on demonstration in-memory stores that skip path validation. For production, the developer makes two changes. She replaces the in-memory store with her own storage, and she adds validation that rejects every path outside `/memories`.